**`Path not found` and `Path contains ".."`**

Claude Code's `claude plugin validate` has two messages about component paths in a plugin manifest:

```text
Path not found: <path>. The runtime loader will report this as a load failure.
Path contains ".." which could be a path traversal attempt: <path>
```

The first means the listed path doesn't exist; correct the path or create the directory. The second means the path escapes the plugin directory; replace it with a path inside the plugin root.